**Decision guide: which parameter narrows a List Users request?**

The beta endpoint `GET /v1/organizations/users` in the Claude API lists an organization's members. Its optional query parameters are `after_id`, `before_id`, `email`, `limit` and `roles[]`. The first two and `limit` govern paging, so the choice of filter comes down to `email` or `roles[]`.

**You know the person's address.** Use `email`. It filters members by user email, and the value has to be in email format, as in `email=user@example.com`.

**You want everyone who holds a given role.** Use `roles[]`. A member is returned when their `role` equals one of the values you supply.

**You want several roles in one result.** Repeat `roles[]` once per role. The values are OR'ed, so asking for two roles returns members holding either of them.

Before picking role values, identify the kind of organization you are querying, because the accepted set differs:

| Organization type | Values accepted by `roles[]` |
|---|---|
| Console and API organizations | `user`, `developer`, `billing`, `admin`, `claude_code_user` |
| Claude Enterprise organizations | `user`, `owner`, `primary_owner`, `membership_admin`, `managed` |

Only `user` appears in both rows. A request for `developer` members fits a Console or API organization, whereas a request for `membership_admin` members fits a Claude Enterprise organization.

This call finds the billing and admin members of a Console organization:

```bash
curl -G https://api.anthropic.com/v1/organizations/users \
    --data-urlencode 'roles[]=billing' \
    --data-urlencode 'roles[]=admin' \
    -H 'anthropic-version: 2026-10-21' \
    -H "Authorization: Bearer $ANTHROPIC_API_KEY"
```